When one Terraform project has to cover both your Claude Enterprise organization, where the beta Claude Tag API is available, and your Claude Console organization, plan on two Anthropic provider blocks. The reason is that Console and Enterprise organizations are distinct from each other, so each gets a block of its own. The provider feature that supports this arrangement is called multiple identities.